Nadia runs IT for a design firm and reviews add-ons before staff install them. A designer asks to use a plugin that sets guardrails for Claude. On its marketplace page Nadia sees a one-word trust label next to "Developer tier" and wants to know what it actually vouches for.

The plugin is Hookify, and its developer tier in the Claude marketplace is Verified. The marketplace defines the label this way: "Verified plugins come from developers whose identity Anthropic has verified." The statement is about who the developer is, and Anthropic is the party that did the verifying. For her review notes, Nadia can record that Hookify carries the Verified tier and that this means Anthropic has verified its developer's identity. The listing includes a "Learn more" pointer beside that definition.